**The marketplace owner's part in a company-wide Claude Code plugin rollout**

The marketplace owner has three jobs when a Claude Code plugin is rolled out to a company. The owner keeps the catalog in a repository that only the company can read, sends out the add command for the host, and says what each person needs on their machine. For GitHub, the add command has this form:

```text
/plugin marketplace add your-org/your-marketplace
```

Each person needs read access to the private git repository, with credentials already stored on their machine.